Schemas written for other tools often express "exactly one of these shapes" in a form that the Claude API refuses for structured outputs. This one gets a 400 error:

```json
{ "oneOf": [{ "type": "boolean" }, { "type": "string" }] }
```

Negating a schema with `not` fails the same way. For alternatives, keep `type` and `properties` inside each branch and leave nothing but annotations like `description` or `title` at the outer level. The keyword to write in place of `oneOf` is `anyOf`. Claude 5.5 and earlier models handle some rules and limits differently.